The lbo-model skill, part of the model-builder plugin in Anthropic's financial-services GitHub repository, uses a four-color convention for cells in an LBO (Leveraged Buyout) model. Hardcoded inputs are blue (0000FF), calculated formulas are black (000000), same-tab links are purple (800080), and cross-tab links are green (008000). Its formatting checklist also requires that all numbers be right-aligned and that no cell show an error value such as #REF!, #DIV/0!, #VALUE! or #NAME?.